Before a hackathon weekend, the organizer at a student investing club wants to know whether the club's Anthropic account can run a personal finance chat demo at all.

For the copilot-kit-ag-ui finance assistant quickstart in anthropics/claude-quickstarts, there are three things to confirm. Credentials come in one of two forms: the environment variable `ANTHROPIC_API_KEY` is set, or a profile created with `ant auth login` exists (`ant` is the command-line tool that provisions the agent). The account must have the Managed Agents beta, the feature in which Anthropic hosts the agent loop and its container. Finally, the organization needs 30-day data retention, because the agent runs on `claude-fable-5`, and that model is not available under zero data retention.